**Total beginner here. My company has Claude Tag. How do I give it something to do for the first time?**

There are two steps. Check that Claude Tag has been added to your Slack channel, and then send it your first message. The order matters: confirm that it is in the channel before you write to it. Claude Academy covers this in "Hand Claude Tag your first task," part of the collection "Building effective human-agent teams." If you are unsure what to ask for, the same collection has "Tasks to try with Claude Tag in your workspace," a catalog that gives the starting prompt for each task.